`client.beta.sessions.events.send()` works regardless of session status in Claude Managed Agents (beta), apart from two states that admit settle events only. One is `stop_reason: requires_action`, when a call is waiting on the client; with async tools, a `user.message` is usually accepted there as well. The other is `budget_reached`, when the session is paused at its budget, where the settle events are `user.tool_confirmation`, `user.tool_result`, `user.custom_tool_result` and `user.interrupt`. Outside these states, new events can be enqueued at any time.